The `model` field of an agent configuration in Claude Managed Agents selects the Claude model that powers the agent, and it has no effect on the feature's release status. An agent configuration is a reusable, versioned definition of an agent's persona and capabilities. Whether `model` holds `claude-haiku-5-5`, `claude-fable-5-2` or `claude-opus-4-8`, the configuration is a beta feature, because beta status applies on every model.